A data-science team reapplies its Claude Managed Agents setup from a script every hour and wants a change log of the environments its agents use. The engineer fears hourly noise and has begun writing code to compare snapshots.

Environment webhooks already stay silent for no-ops. There are four `data.type` values:

- `environment.created` fires on creation.
- `environment.updated` fires when at least one field changed; a no-op update emits nothing.
- `environment.archived` fires on archival; re-archiving an already-archived environment emits nothing.
- `environment.deleted` fires on deletion, including deletion of an already-archived environment.

An hourly script that resubmits identical values therefore adds no log entries. An environment that is archived and later deleted produces both events. Subscribe in Console under Manage -> Webhooks and fetch the environment for details, except after `environment.deleted`, which is final with no object to fetch.